The team building a customer support bot for a bicycle retailer sees **Connected** beside their Azure Key Vault key in the Claude Console and wonders what remains before the bot's workspace uses it. On Claude Platform, a customer-managed encryption key (CMEK) has to be attached to a workspace, and attaching is permanent.

An Organization Admin does it on the Data retention page:

1. Select the workspace from the dropdown menu at the top.
2. Choose the key under **Encryption key** and click **Save**.
3. Select the checkbox confirming that the CMEK documentation has been read, then click **Confirm**.

The message **Workspace settings updated.** appears. Once the key takes effect, Anthropic's calls to it show up in the cloud provider's audit log. On Azure, that trail depends on the vault having a diagnostic setting for the `AuditEvent` log category.